**Recurring work and the Claude feature built for it**

Suppose an analyst consults the same survey results and historical data week after week, wants every answer from Claude to cite sources and follow a house template, and has colleagues who should start from identical material. Repeated references, steady response requirements and a shared team foundation are each a reason to set up a project in Claude, a workspace that holds documents and instructions for all its chats. The value of a project shows most in continuing work like this, more than in a single question. Bringing the colleagues in depends on a Claude for Work plan (Team or Enterprise).